**Naming tools that touch different services**

An agent that works with both a database and a storage service could end up with tools whose names don't reveal which system they belong to, and the problem grows with every tool added. In Claude Managed Agents (beta), the way to keep selection among custom tools unambiguous is to put the resource at the front of each name: `db_query` for the database, `storage_read` for storage. This practice is called namespacing.